**Q: Which Helm value controls how large a thread a self-hosted Claude Managed Agents server can read? Searching for "event read" in my values file finds nothing.**

The value to change is the server chart's `server.resources.limits.memory`. By default, the event read limit (`limits.max_event_read_bytes`, the most bytes of one thread's events that the server reads into memory) depends on the container's memory limit. On Kubernetes, that memory limit defaults to 6 GiB, which gives a 1 GiB read limit.

Raise the memory value, and if you set `server.goMemLimit`, raise that too. Then apply the change: run `helm upgrade` from the installed release's archive, not a newer one, with every values file and `--set` value that your servers use now. Restart the servers with a rollout restart, and check the rollout status.